**Is transcript retrieval for Claude Code still a beta capability?**

Pulling the transcript of a Claude Code session was no longer a beta capability as of August 26, 2026, and Cowork sessions changed status at the same time. Beta still applied to the products newly added that day, namely Claude Science and Claude for Microsoft 365. The feature that graduated for Claude Code and Cowork was the set of session endpoints in the Compliance API.